**Worked example: a document assistant that streams its second answer**

A developer builds a document summarizer with the Python SDK and `claude-opus-5-6`. It uses prompt caching, and the developer wants cache diagnostics, which compares consecutive requests and reports where the prompt diverged, to run even when output is streamed. The feature is stable on the Claude API and on Claude Models on Google Cloud (Anthropic managed); this example calls the Claude API.

The opening request is an ordinary `client.beta.messages.create` call. It opts in with a `previous_message_id` of `None`, since no response precedes it.

```python
import anthropic

client = anthropic.Anthropic()
SYSTEM = "You are an AI assistant analyzing a large document. <document>...</document>"

r1 = client.beta.messages.create(
    model="claude-opus-5-6",
    max_tokens=1024,
    cache_control={"type": "ephemeral"},
    system=SYSTEM,
    messages=[{"role": "user", "content": "Summarize section 1."}],
    diagnostics={"previous_message_id": None},
)
```

For the second turn, the developer reuses `SYSTEM`, adds `r1.content` as the assistant message followed by a new question, and references `r1.id`. A non-streaming version would send these same arguments to `client.beta.messages.create`. Here they go to `client.beta.messages.stream`.

```python
with client.beta.messages.stream(
    model="claude-opus-5-6",
    max_tokens=1024,
    cache_control={"type": "ephemeral"},
    system=SYSTEM,
    messages=[
        {"role": "user", "content": "Summarize section 1."},
        {"role": "assistant", "content": r1.content},
        {"role": "user", "content": "Now summarize section 2."},
    ],
    diagnostics={"previous_message_id": r1.id},
) as stream:
    for text in stream.text_stream:
        print(text, end="", flush=True)
    print()
    r2 = stream.get_final_message()

print(r2.diagnostics)
```

At the event level, the API places the full `diagnostics` field on `message_start`. The Python code does not need to inspect that event, because the message returned by `stream.get_final_message()` exposes the value as `r2.diagnostics` once the text has been consumed.